**What happens when a running session's token is rejected in Claude Desktop on 3P**

When the credential of a session already in progress is rejected, Claude Desktop on 3P by default tries to recover on its own rather than interrupt the user. It launches the organization's credential helper once more, meaning the local program configured with `inferenceCredentialHelper` that outputs the inference token. Administrators can disable this behavior with `inferenceCredentialHelperSilentRefreshEnabled`. The helper tells this recovery run apart from a user-started one by reading its environment, where the app sets `CLAUDE_HELPER_CONTEXT=mid-session-refresh`.